During a product launch, a fintech app's analytics chart of Claude organization events flattens at exactly 5,000 for the busiest hours. The loader makes one request per hourly time range and stores whatever comes back.

The loader is window polling the Compliance API's Activity Feed, where a page holds at most 5,000 activities. A response with `has_more: true` means that the window might contain more than one page. One fix is to page within the window, passing the response's `last_id` as `after_id` on the next request and stopping when `has_more` is `false`:

```bash
curl --fail-with-body -sS -G \
  "https://api.anthropic.com/v1/compliance/activities" \
  -H "x-api-key: $ANTHROPIC_COMPLIANCE_ACCESS_KEY" \
  -H "anthropic-version: 2026-10-21" \
  --data-urlencode "created_at.gte=2026-04-20T07:00:00Z" \
  --data-urlencode "created_at.lt=2026-04-20T08:00:00Z" \
  --data-urlencode "limit=5000" \
  --data-urlencode "after_id=$LAST_ID"
```

Here `LAST_ID` holds the previous response's `last_id`. The other fix is a smaller time window, such as 15 minutes in place of an hour.